**What does the Chrome DevTools plugin give Claude for tracking down slow pages?**

For performance work, the Chrome DevTools plugin (chrome-devtools-mcp in the Claude marketplace) records performance traces and memory snapshots, which serve to diagnose bottlenecks in a live Chrome browser. It also runs Lighthouse audits. In addition, its listing says it provides actionable performance insights, and these include CrUX field data. You reach these features by asking Claude in plain language, for instance with the listing's example: "Record a performance trace while I scroll the page and tell me what's slow".